A security control that someone has attested as Failed in Security posture needs follow-up, and an alert from your security information and event management (SIEM) system can prompt it. Over the Compliance API Activity Feed activities you stored, select attestation updates that were not automatic and that carry the Failed status:

```sql
type == "org_security_control_attestation_updated"
AND status == "control_failed"
AND actor.type != "system_actor"
```

Translate the generic syntax for your own SIEM. The status value that stands for Failed is `control_failed`.